Set `instructions` whenever a Claude Messages API request uses threshold compaction (the beta that summarizes older context at a token trigger) alongside `tools`. The parameter should hold a prompt that explicitly tells the model not to call tools, which prevents the failure where a tool call replaces the summary and the `compaction` block comes back with `content: null`. A message thread doesn't accept `instructions`. An example prompt:

```text
Summarize the transcript inside <summary></summary> tags. Include relevant information in the summary for continuing the task in the next context window. Do not call any tools while writing this summary; respond with text only.
```